"Intro to Projects" is a tutorial offered by Claude Academy at https://academy.claude.com/tutorials/intro-to-projects. It is listed for Claude.ai and has a length of 7 minutes. The tutorial teaches how Projects, a Claude.ai feature, can streamline a person's workflow with Claude and lead to conversations that are more organized and efficient.